**Matching a file-handling need to a feature**

A developer has a chart image that an agent must read. Another wants the agent to process files in its sandbox and return what it produces. A third is tired of uploading an identical document for each new session. On a self-hosted Claude Managed Agents server, all three needs point to the same feature: the Files API, which is in preview there and works only after the operator sets up a file store.